Two checks come before contacting support about a Claude Tag Bundle repositories request that fails on every retry. One is on GitHub: look at each GitHub organization in the Bundle for anything that shuts out Claude's GitHub App, such as an IP allowlist. The other applies when the request adds a repository: ask the Anthropic account team whether your organization's data is stored outside the US. Halt the retries while you check. If both come up empty, support is the next step for a `503` that doesn't clear in the Claude Tag API beta, available to Claude Enterprise organizations only.